**Readiness check: four things to confirm before adding MCP servers to Claude Managed Agents**

The MCP connector lets an agent in Claude Managed Agents connect to Model Context Protocol (MCP) servers, which give it external tools, data sources and services over one standardized protocol. Four conditions determine whether it fits a project.

1. **Release stage.** The connector is a beta feature, and its beta header is `managed-agents-2026-04-01`.

2. **Platform.** It is offered, in beta in each case, on the Claude API, Amazon Bedrock, Claude Platform on AWS and Claude Models on Google Cloud (Anthropic managed). Amazon Bedrock works differently from the other three: AgentCore Gateways replace MCP server URLs, and the default permission policy is not the same. Read the Bedrock guidance for Managed Agents before designing an agent there.

3. **Model.** The agent's model must be one of these:
   - Fable: claude-fable-5-2, claude-fable-5-1, claude-fable-5
   - Mythos: claude-mythos-5-2, claude-mythos-5-1, claude-mythos-5, claude-mythos-preview
   - Opus: claude-opus-5-6, claude-opus-5-5, claude-opus-5, claude-opus-4-8, claude-opus-4-7, claude-opus-4-6, claude-opus-4-5-20251101
   - Sonnet: claude-sonnet-5-6, claude-sonnet-5-5, claude-sonnet-5, claude-sonnet-4-6
   - Haiku: claude-haiku-5-5, claude-haiku-4-5-20251001

4. **Data retention.** Managed Agents, the MCP connector included, is not eligible for zero data retention (ZDR). The one exception is self-hosted Managed Agents under Legacy ZDR. A session is a stateful resource, and its transcript persists until you delete it.

A team running claude-sonnet-4-6 on the Claude API passes the platform and model checks and declares its servers by URL. The same team on Amazon Bedrock would use AgentCore Gateways in place of those URLs.